**I assumed the Send plugin for Claude had a long list of tools, one each for slides, analytics, lead capture and so on. Is that right?**

No. The Send plugin, which publishes HTML made in Claude as a sharable link, lists exactly two tools on its Claude marketplace page: `CreateDocument` and `EditDocument`. The listing does describe many features, including analytics, lead capture and password protection, and many kinds of output, from slides to websites. None of those appears as a separately named tool. Under the listing's Tools heading you will find only `CreateDocument` and `EditDocument`.